The `.claude/skills` directory at the root of a GitHub repository is where Claude Managed Agents (beta) finds repository skills, which act as instructions for the agent and load at session start without a review step. Two precautions limit the risk of a malicious skill. Mount only repositories you trust, and if a repository accepts outside contributions, review its `.claude/skills` directory before mounting it on a session.